A student who has to link a claim to evidence can fill in "I claim ____. My evidence is ____. This supports my claim because ____." For a case where an observation changed an earlier idea, there is "I thought ____ but I observed ____. Now I think ____." Students in all three tiers get both frames, since they are printed on each science worksheet built with `k12-lesson-differentiation`, Anthropic's skill for adapting a lesson into tiered versions.